**First week on AWS! My lead asked me to connect our Rust app to Claude through Bedrock in us-east-1. What do I install and write?**

Enable the Bedrock feature of Anthropic's Rust SDK, which is in beta:

```bash
cargo add anthropic --features bedrock
```

Then build the client, naming your region:

```rust
let client = anthropic::platforms::bedrock_mantle::ClientBuilder::from_env()
    .region("us-east-1")
    .build()?;
```

`ClientBuilder::from_env()` finds the default AWS credentials for you, which `Client::builder()` would not do. Before committing, ask which Claude model the app will call, because that decides the module. Models offered on `bedrock-runtime` only, such as Claude Opus 5.6, need the `bedrock` module instead of `bedrock_mantle`. The crate's `src/platforms/<module>/mod.rs` shows the setup for each module.